**Why the `Report:` line says `kept local`**

If you ask Claude, inside a Claude Code session, to run your plugin's eval suite, the output's `Report:` line reads `kept local`. Runs of `claude plugin eval` launched by a session don't publish their HTML report by default. When you do want that report published, have the command include the option `--publish-report`, as in `claude plugin eval . --publish-report`.